Priya is a technical writer comparing how several vendors describe the same networking feature. She gives Claude Code a broad question and sees a single search call in the conversation. She assumes that one call means one query, worries that the coverage is thin, and starts splitting her question into many tiny prompts by hand.

One call in Claude Code can do more work than it appears to. The built-in WebSearch tool, which queries Anthropic's web search backend and returns result titles and URLs, may issue up to eight backend searches within a single call. Eight is a ceiling, so a given call can involve fewer. Priya doesn't need to read the one visible call as one lone query. To read any of the pages that come back, Claude uses the separate WebFetch tool.